A team that builds a valuation model for a different company in each Claude Managed Agents (beta) session can keep a single copy of its scoring criteria. Embedding the markdown in every `user.define_outcome` event as `{"type": "text", "content": RUBRIC}` works, but uploading it once lets each session refer to the same document by ID as `{"type": "file", "file_id": rubric.id}`. The upload goes through the Files API, shown here with the Python SDK:

```python
rubric = client.files.upload(file=Path("/tmp/rubric.md"))
```